`runner.params[:messages].last` holds this turn's tool results once `runner.next_message` returns in the Ruby SDK's tool runner (beta) for the Claude API. They form a user-role message that has not been sent yet, and the runner has no hook that returns them. On an error block, raise to stop the loop, or log and let Claude handle it. Break when no message comes back or the stop reason is not `:tool_use`.

```ruby
loop do
  message = runner.next_message
  break unless message

  tool_results = runner.params[:messages].last
  if tool_results && tool_results[:role] == :user && tool_results[:content].is_a?(Array)
    tool_results[:content].each do |block|
      if block[:type] == :tool_result && block[:is_error]
        raise "Tool failed: #{block[:content]}"
      end
    end
  end

  break if message.stop_reason != :tool_use
end
```